**I need Claude Sonnet 5.5 to generate a translation that could run to 200K tokens. Will a regular Messages call handle it?**

No. On the synchronous Messages API, Claude Sonnet 5.5 outputs at most 128K tokens, which is short of your 200K target.

The route for longer output is the Message Batches API, where Claude Sonnet 5.5 supports up to 300K output tokens. That higher limit is in beta and requires this beta header:

```
output-300k-2026-03-24
```

You need both pieces: submit the job through the Message Batches API and include the header. The 300K figure belongs to batch requests, and the synchronous limit for Claude Sonnet 5.5 is 128K.